Which Claude API cost lever is meant to be switched on early and then never switched off? It sits in the group that lowers spend without lowering output quality, the free wins, alongside input-token hygiene, loop hygiene, output-token hygiene and batch processing. That group goes first, ahead of any exchange of cost for intelligence. The lever that stays on permanently is prompt caching.